A project that scores LOW on both axes of its impact self-assessment needs a higher-impact angle, and one with an optimization function mismatch needs its problem reframed. Anthropic's Bio-Research plugin handles both cases the same way in its problem selection workflow: the researcher goes back to Skill 1, where ideas are generated. The two conditions are the red flags attached to Skill 3, impact assessment, in the Meta-Framework of the scientific-problem-selection skill.